**Our channel has GitHub attached, but my planning doc is in my own Google Drive. Can Claude Tag use both in one request?**

Yes. Claude Tag can combine a shared connector that an admin attached to the Slack channel with a personal connector from your own Claude account. Anthropic illustrates this with Priya in #checkout-migration, a channel connected to GitHub. She asks: "@Claude check my Google Drive doc 'Checkout migration, Q3' against what we've shipped. What's still open?" Claude reads the merged pull requests through the channel's GitHub connector. It reads the doc, which only Priya can open, through her Google Drive connector, separately from the channel's work. It then posts what shipped and what's left. Before personal connectors were announced on September 24, 2026, Claude would have stopped at the doc.